**Can I filter on a long list of tag values at once?**

*I assumed the cap of 20 filter values in the Usage and Cost Analytics API applied to each tag separately. I sent 12 values for one project tag and 12 for another, and got a `400`. Is that a bug?*

No, the cap counts the whole request. In reports by project and project tag, a beta feature that uses the header `analytics-usage-cost-2026-08-24`, filtering by more than 20 tag values in total produces a `400` error. Your two lists add up to 24 values, which is over the limit. Send fewer values per request so that each one carries 20 tag values or fewer across all of its tag filters.